Nadia, a network engineer, is cleaning up a colleague's Claude Gateway trial. The teardown removed most resources and then halted at the network, and she wants to know whether something broke.

The halt is intended. The Claude Gateway Terraform (Cloud Run) example in the anthropics/claude-code repository sets `deletion_policy = ABANDON` on the Private Services Access peering, so it is never torn down automatically. The reason is that this service-networking peering is shared by every private-IP service on the VPC. On the dedicated VPC the module creates, `terraform destroy` consequently stops at the network step.

Once the Cloud SQL instance is gone, Nadia deletes the peering by hand and re-runs the destroy:

```bash
gcloud services vpc-peerings delete --service=servicenetworking.googleapis.com \
  --network=cc-gateway-vpc --project=<project>
terraform destroy
```

She substitutes her own project for `<project>` and confirms that the database is deleted before running the first command.